An IT administrator at a translation bureau keeps a local log of everyone who asked for a bigger spending allowance. On Monday her log showed twelve entries, but a fresh call to the Claude API returned only eleven. The missing entry belongs to a translator who left the team last week, and she suspects a bug in her script.

The script is working correctly. The List Spend Limit Increase Requests endpoint of the Claude API, `GET /v1/organizations/spend_limit_increase_requests`, excludes any request whose requester is no longer a member. Once the translator stopped being a member, that person's request stopped appearing in the results. When the administrator reconciles her log against the endpoint's `data` array, she should expect this gap for departed members and should not treat the endpoint's output as a record that includes former members' requests.